Dynamic workflows in Claude Code, scripts Claude writes to orchestrate many subagents, can be used on five surfaces: the CLI, the Desktop app, the IDE extensions, non-interactive mode with `claude -p`, and the Agent SDK. The settings that disable workflows, such as `"disableWorkflows": true`, work identically across all of them, so no surface has its own separate set of disable settings.